`.claude.local.md` is the file that the claude-md-improver skill recommends for personal preferences that are not shared with the team. The skill, part of Anthropic's CLAUDE.md Management plugin, also says to add this file to `.gitignore`. It differs from the project root `./CLAUDE.md`, which the skill describes as the primary project context for Claude Code, checked into git and shared with the team.